A backend engineer has written three careful paragraphs explaining a flaw in an open-source framework, and he worries the maintainers still won't believe him. More prose is unlikely to help.

Anthropic's "Preparing your security program for AI-accelerated offense" recommends two attachments for a vulnerability report. The first is a working reproduction, meaning a proof-of-concept the maintainer can run or a test case that fails. Anthropic considers this more credible than any amount of explanation. The second is a proposed patch, one the reporter would accept if they were the maintainer. A patch shows that the reporter understands the codebase well enough to fix the problem in a way that fits the project's conventions. The engineer writes a failing test, prepares a fix in the framework's own style, and sends both with his report.